Getting a team's workflow into Claude's hands in Slack comes down to loading the right plugin in the sessions where that team works. Plugins carry components like skills, hooks, and MCP servers. What loads them is a Claude Tag Bundle, which provides tools in every channel and workspace that it has been attached to. Claude Enterprise organizations can control a Bundle's plugin list from their own systems with the beta Claude Tag API.